Priya owns a small candle shop and has been paying for short-video ads for three months. She wants help in Claude with the whole job: checking her setup, finding money that goes nowhere, planning the next push and reporting on it.

TikTok Ads Skills by PaidSync.ai, a plugin listed in the Claude marketplace, matches that range of work. It bundles six TikTok Ads skills: account audit, wasted spend, pixel and Events API check, creative fatigue, campaign build and results recap. Each skill handles one task, so Priya could audit her account, look for spend that is not paying back, and later write a monthly recap, all from the same plugin. To get it, she opens the plugin's page in the Claude marketplace and chooses "Add to Claude".